**Q: I assumed pregnancy reporting in a trial only concerns female participants. Is that how the clinical-trial-protocol skill from Anthropic writes it?**

No, it covers partners too. In the pregnancy reporting text (protocol Section 8.3.9) that the skill in anthropics/life-sciences has Claude draft, male participants must report it if their partner becomes pregnant during the study. That pregnancy is reported to the sponsor within 24 hours and is followed to its outcome. The same text handles pregnancy registries: when a registry exists for the intervention being studied, the participant is given information about it and encouraged to take part. Joining the registry is voluntary.